**Honestly, aren't AI decisions for schools a job for tech people? Why does this kit have teachers training teachers?**

The Claude Academy kit AI Fluency for pK-12 Train the Trainer starts from a different view: educator voice belongs at the center of AI decisions. Its reasoning has several parts. AI is reshaping education right now, and the decisions made today will shape classrooms for years. Educators are closest to the impact, so they have to be in the room when those decisions get made. And no algorithm can replicate the relational, human work at the heart of teaching. That argument is the reason behind everything a facilitator leads with the kit.